**Lists from Claude Opus 5.6 break in two after a code snippet. Renderer bug?**

It may be the model's formatting. If a bullet closes with a code block or a quote, Claude Opus 5.6 can leave that block unindented. The block then looks cut off from its bullet, and the list splits. Anthropic saw this most often in testing when the model wrote messages through a tool. If your output shows the problem, add one sentence to the system prompt:

```text
When a quote or code block belongs to a bullet, indent it under that bullet so the list stays one list.
```

That sentence stopped the splitting in Anthropic's testing. For a conversation that's already running, send the instruction in a new message, because a mid-conversation system prompt edit can return a 400 error.